A developer on Ubuntu wants Claude to use dedicated file-search tools rather than shell commands. He added an allow rule to his settings file, and nothing changed.

On macOS, Linux, and WSL, Claude Code leaves out Glob (search by file name) and Grep (search file contents) by default, and an allow rule in a settings file doesn't bring them back. He has to name them when the session starts, with `--tools` or `--allowedTools`, or through the equivalent options in the Agent SDK. The two flags behave differently. `--tools` provides exactly the ones listed, so naming only `Grep` there yields Grep without Glob. `--allowedTools` restores the pair as soon as either name appears:

```bash
claude --allowedTools Grep
```

That launch gives him both Glob and Grep.